**Fallback models as a way forward after a Claude API refusal**

Fallback models offer one of two routes past a refusal (`stop_reason: "refusal"`) on the Claude API. The request goes to one of them, and the conversation then stays on the model that answered. Two refusal categories are shut out of this route: `general_harms` and `reasoning_extraction`. For those, the other route is the only one, which means removing the declined turn, rephrasing it, or clearing the history.